The policy-starter skill in Anthropic's ai-governance-legal plugin (claude-for-legal repository) tells Claude to mark its draft AI usage policy with `[review]` flags, tags that point the attorney to a decision. A flag goes on every choice point and judgment call. Every threshold, every named tool, every disclosure trigger and every enforcement consequence becomes a `[review]` line. Each drafted section also ends with `[review]` open questions at the bottom.